Two versions of a home-renovation cost estimator share one codebase, one on Claude Haiku 4.5 and one on Claude Opus 4.5. Both send the full history back each time. After a materials price lookup finishes and the homeowner asks something new, the Opus version carries reasoning that the Haiku version has lost.

The difference is a per-model default in the Claude API. Once a tool use cycle is complete and a new `user` turn begins, that cycle's thinking block no longer has to remain in context. Claude Haiku 4.5 strips previous thinking blocks, so the API drops the block automatically when it is passed back. Claude Opus 4.5 keeps previous thinking blocks, so the block stays and counts toward the context window. To remove it there, the developer uses thinking block clearing, a context editing strategy that manages thinking blocks from earlier turns.